The end-to-end judge in the Claude Cookbook's Retrieval Augmented Generation (RAG) guide, published July 2, 2024, is a model that grades the answers of the RAG pipeline. For each test question it compares the pipeline's Generated Answer with a reference Correct Answer and returns a verdict in this format:

```
<content>
<explanation>...</explanation>
<is_correct>true</is_correct>
</content>
```

The `explanation` element holds the judge's reasoning, and `is_correct` is set to true or false. In the guide's recorded run, Claude 3.5 Sonnet served as the judge and Claude 3 Haiku generated the answers.